A nonprofit director says to Claude, "Walk me through this document and annotate the important parts," and he wants a say in what gets marked. The collaborative annotation workflow in the view-pdf skill, part of Anthropic's pdf-viewer plugin, builds in his approval. It tells Claude to open the document with `display_pdf`, then use the `interact` tool's `get_text` action on the relevant page range to understand the content. Claude next proposes a batch of annotations, describing what it will mark. On approval, it applies them with `add_annotations` plus `get_screenshot`, which captures the page as an image. Claude then shows him the result, asks for edits and iterates. When the work is done, Claude reminds him that he can download the annotated PDF from the viewer toolbar.